The change ticket at a tool-lending library platform reads, "Shorten review file lifetime to 365 days, new files only." The engineer assigned to it has to correct the last three words.

The bucket is customer-owned storage on Amazon S3 for Enterprise Frontier Safeguards (beta). Its setup file has `ReviewExpiryDays` (`review_expiry_days` in Terraform), the number of days after which Safety Case files and the team's responses expire. A new number reaches the files already in the bucket too. Dropping from the default 2,555 to 365 can therefore expire older files and remove earlier versions, the copies left behind by expired, replaced, or deleted files.

She rewrites the ticket to say that existing files are affected. Since files expire even with an unfinished review, she also asks the Anthropic account team before lowering the number.